Priya leads a small engineering team that builds AI agents, programs in which a model carries out tasks on its own. Returning from leave in late May 2025, she wanted to know what Anthropic had just added for developers like hers and whether her team could try it yet.

On May 22, 2025, Anthropic announced four new capabilities on the Anthropic API, aimed at building more powerful AI agents. They were the code execution tool, the MCP connector, the Files API, and the ability to cache prompts for up to one hour. Anthropic made all four available in public beta on the Anthropic API at the announcement, so Priya's team could start with them then. Anthropic pointed developers to its documentation, and to the keynote from its developer conference, to see the capabilities in action.